**Q: Our self-hosted Claude Managed Agents server pings the Claude API about once a minute even when nothing's running. Is it making model calls behind my back?**

Those are credential checks, and they run no inference. When the Claude API is the inference provider (the service answering model calls), the server asks the Claude API whether its model-call credential is valid. It does so at startup and every 60 seconds after that. To use a different interval, change `health.check_interval`. The checks also omit the three ID headers that model calls can carry: `anthropic-managed-agents-session-id`, `anthropic-managed-agents-agent-id`, and `anthropic-managed-agents-environment-id`.